**Diagnosing `Authentication failed` in Okta federation**

A workload exchanges its Okta token with Anthropic through Workload Identity Federation and gets back `401`, `authentication_error`, with the message `Authentication failed`. The response is opaque, so the reason for the denial has to be found elsewhere. Open the Claude Console and go to `platform.claude.com/keys/workload-identity?tab=history`, which is the authentication history page, to read why the exchange was denied.